**How many MCP beta headers to send**

One per request is the rule for the Claude API's Model Context Protocol (MCP) connector, which is in beta. The connector exists in several versions, each switched on by its own beta header, and the one you pick should be accepted by the platform you call. The limit covers only the connector's headers, so betas for other features can travel in the same request. You can recognize the connector's headers by their shared prefix, `mcp-client`.